**Q: Hi! I wanted to show an artifact to someone outside my company and couldn't share it publicly. I can't give a response a thumbs up either. IT says we use "CMEK" on Claude Enterprise. Related?**

Yes, both follow from it. CMEK stands for customer-managed encryption keys, and it changes some features in a Claude Enterprise organization. Artifacts can be shared with people inside your organization, but not publicly. Response ratings are off, so members can't use thumbs up or thumbs down on Claude's responses.

You may run into a third change: Claude in Slack is off. Claude declines requests there, even if an admin turns the product on.